**Why people outside your Claude organization can use `@Claude` in a Grid**

Someone with no Claude account may still get answers from `@Claude` after you pair one Slack Enterprise Grid workspace with Claude Tag. Membership in the paired workspace is enough for channels that belong only to it, even for a person who is also in other workspaces of the Grid. Under certain conditions, a channel shared with the paired workspace also gives access to people from unpaired workspaces. This is the default for a pairing made with a `workspace_` code; an admin narrows it to Claude organization members by restricting who can use Claude.